**I keep a list of the tools I configured as `always_ask` in Claude Managed Agents and prompt for approval whenever one of them is called. Any downside?**

You will miss some requests. A tool with the `auto` permission policy also needs your decision when the server reaches no determination about a call, and such a tool isn't on your list. Check what the event says instead of what you configured. In TypeScript, the condition on an `agent.tool_use`, `agent.mcp_tool_use` or `agent.custom_tool_use` event is:

```ts
event.evaluated_permission === 'ask'
```

That single test covers `always_ask` calls and undetermined `auto` calls alike. Whenever it is true, respond with a `user.tool_confirmation` event that allows or denies the call.